**What counts toward usage when evaluating /code-review**

Two activities draw on a user's usage when measuring Claude Code's `/code-review` against past bugs. One is building the test set of old pull requests, and the other is running evals. Access is for eligible Claude subscriptions, and as of December 14, 2026 the feature is a beta. These terms apply to the Claude Code command `/eval-builder`.